Lukas, an operations manager at a bicycle courier company, writes long weekly updates that begin with background and reach the important news halfway down. His chief executive replies with questions the update already answered further on.

The status-report skill in the Operations plugin, from Anthropic's anthropics/knowledge-work-plugins repository, has a tip for this: lead with the headline. Its reasoning is that "Busy leaders read the first 3 lines. Make them count." For Lukas, that means moving the main news to the opening lines and letting the background follow. The skill's template places a 3-4 sentence Executive Summary right after the title, author and date, then an Overall Status of On Track, At Risk or Off Track. He invokes the skill with `/status-report`.